One `catch` block handles every vault failure in a dental supply reorder agent and logs "vault error". The developer wants clearer logs. The code runs in a `limited` cloud sandbox on Claude Managed Agents (beta), where the Claude API rejects vault requests with four messages, told apart by status and opening words:

- 400, `Requests sent from a sandbox with restricted network access are not allowed to validate a credential.`: validating an `mcp_oauth` vault credential.
- 403, `The organization that sent this request is not allowed from this sandbox.`: another organization owns the key.
- 403, `Requests sent from a sandbox with restricted network access are not allowed to set`: a credential request set something disallowed in `auth`.
- 403, `Requests sent from a sandbox with restricted network access are not allowed to use this endpoint.`: creating or updating a vault or vault credential.

All four are fixed by moving the call out of the sandbox.